**Q: Since the Python `ChatBot` in Anthropic's customer support agent guide already has a try/except, I assume `process_user_input` never throws. Safe to call it bare?**

It can still throw. The try/except in `generate_message` covers only the Claude API request made with `messages.create`:

```python
except Exception as e:
    return {"error": str(e)}
```

`process_user_input` checks for that `"error"` key after both the first call and the follow-up call, and it returns an ordinary string beginning with "An error occurred: ". Nothing is raised on that path.

A request that succeeds but leaves no usable text block is treated differently:

```python
raise Exception("An error occurred: Unexpected response type")
```

That exception reaches the caller. Your code should therefore expect API failures as returned strings and missing text as a raised exception.